A failed tool call can no longer be made to look like a success by rewriting its output: Claude Code 2.1.354 keeps it an error when a managed `PostToolUse` hook does the rewriting. That release also handled server restarts and repeatedly dropped connections differently, replacing a block with a retry, which means the affected hook may execute twice. The hooks concerned are `mcp_tool` hooks, and this entry makes them block if the retry fails:

```
"onFailure": "block"
```